**Q: I've paged through MCP list results before. Does `skills/list` work the same way, and do I need to stitch together a big skill's files from several pages?**

It works the same way, and no stitching is needed. In SEP-2640, the MCP Skills Extension proposal created on 2026-04-23, `skills/list` pagination mirrors the base protocol's list methods. The request accepts an optional `cursor`. When a result includes `nextCursor`, the client passes that value back to retrieve the next page.

An entry is atomic: a skill's `resources` set, the field describing its files, is never split across pages. A skill with many templates and scripts arrives whole on a single page. SEP-2640 has Final status and records the design as accepted, so the current MCP specification is where later changes appear.